**Q: I've sat through too many AI courses that were all slides and theory. Will I build anything in "Claude on Google Cloud"?**

Yes, implementation is a stated part of it. In the Claude Academy course "Claude on Google Cloud", you implement core API features such as streaming and tool use, where tool use means letting Claude interact with external functions and APIs. You also build systematic prompt evaluation pipelines for testing prompts. Alongside that work, you learn about RAG (retrieval augmented generation) systems and investigate agent architectures. The course expects Python proficiency, and its Model Context Protocol section includes a project that calls the Claude API directly, which is why you need a Claude API key.